`Get`, `Update` and `Remove` on `client.Beta.Organization.Workspaces.ServiceAccounts` are beta methods of the Anthropic Go SDK for one service account within a workspace. They send GET, POST and DELETE respectively to /v1/organizations/workspaces/{workspace_id}/service_accounts/{service_account_id}. Each takes `serviceAccountID`, not `workspaceID`, as its positional string, then a params struct. `Get` and `Update` return `*anthropic.BetaServiceAccountWorkspaceMember`, and `Remove` has a response type of its own.

```go
client.Beta.Organization.Workspaces.ServiceAccounts.Get(ctx context.Context, serviceAccountID string, params anthropic.BetaOrganizationWorkspaceServiceAccountGetParams) (*anthropic.BetaServiceAccountWorkspaceMember, error)
client.Beta.Organization.Workspaces.ServiceAccounts.Update(ctx context.Context, serviceAccountID string, params anthropic.BetaOrganizationWorkspaceServiceAccountUpdateParams) (*anthropic.BetaServiceAccountWorkspaceMember, error)
client.Beta.Organization.Workspaces.ServiceAccounts.Remove(ctx context.Context, serviceAccountID string, params anthropic.BetaOrganizationWorkspaceServiceAccountRemoveParams) (*anthropic.BetaOrganizationWorkspaceServiceAccountRemoveResponse, error)
```